The MCP Server Evaluation Guide, found in the mcp-builder skill of Anthropic's anthropics/skills repository, states that evaluation questions must require deep understanding rather than surface-level knowledge. It names two formats that an author may use. One poses a complex idea as a True/False question that requires evidence. The other is a multiple-choice question in which the LLM answering it must search different hypotheses using the MCP server's tools.